**Reading the failure: 400 or `errored`**

Two symptoms point to a feature that async tools on the Claude Messages API don't support. One is a 400 error on a conversation whose history holds an async tool's running result or late result. If that request sets `compaction`, the cause is compaction on demand, and letting all calls finish won't fix it. The other symptom is a batch entry that comes back `errored`. Look in it for the wait tool or for `status`, because either one causes that outcome in batch processing.